**I remember pypdf and reportlab both being listed as BSD in the PDF skill from Anthropic's research-agent demo. Is that correct, and is pypdfium2 listed the same way?**

You remember the first part correctly: the license list in the PDF skill's REFERENCE.md, in the research-agent demo of anthropics/claude-agent-sdk-demos, puts both pypdf and reportlab under the BSD License. The entry for pypdfium2, the Python binding for PDFium (Chromium's PDF library), is slightly different. It is given as "Apache/BSD License", naming both Apache and BSD, whereas pypdf and reportlab each carry the plain label "BSD License".